Life sciences teams and regulatory teams are the intended users of an Insira connector for Claude. Faster research, less manual effort and better-informed decisions are the benefits that its marketplace listing claims, and the listing attributes them to insights it calls fast, transparent and compliant. That connector is Cortellis Regulatory Intelligence, listed on claude.com.